A developer at an accounting startup has a Claude Managed Agents session building a quarterly spreadsheet and wants the web app to show whether the work has passed review. The session runs an outcome, which is a stated deliverable plus a rubric, sent as a `user.define_outcome` event. A separate grader scores each iteration of the work against that rubric.

Managed Agents (beta) gives two ways to see where the outcome stands. The first is to watch the session event stream for `span.outcome_evaluation_end` events, each of which reports that the grader finished one iteration and carries a `result` such as `satisfied` or `needs_revision`. The second is to poll: retrieve the session and read its `outcome_evaluations` list. A live progress panel that already reads the stream can use the first route, and a page that checks now and then can use the second.